**Finding out whether a prompt actually works**

To see how well a prompt for the Claude API performs, a developer needs two things in order: the prompt itself, and then test inputs to run it against. Writing the prompt comes first, and generating the test data comes second. These two steps open a custom prompt evaluation workflow, as taught in Claude Academy's "Building with the Claude API" course, which demonstrates them on a prompt meant to produce code for AWS use cases.